Dimitri turned off locally run tool servers for his whole organization, yet a handful of contractors on Claude Code 2.1.333 still have theirs running.

Claude Code versions 2.1.331 to 2.1.334 ignore the Enterprise Admin Console's **Allow local MCP servers** switch, which requires 2.1.335 or later. Those versions do follow the JSON on the **Claude Code** page, so Dimitri can control local MCP servers there:

```json
{
  "allowManagedMcpServersOnly": true,
  "allowedMcpServers": [
    { "serverCommand": ["node", "/opt/example/mcp-server.js"] },
    { "serverUrl": "*" }
  ]
}
```

On those versions this JSON lets the listed server run and stops the other local servers that developers, projects, and plugins add. If Dimitri wants the listed server stopped too, he removes the `serverCommand` entry and keeps only `serverUrl` entries in the list. The `*` value allows every remote server he hasn't blocked.